Direct calls to Claude from an iPhone or a Mac have their own authentication method on Claude Platform. It applies to iOS and macOS apps, it requires the developer to register the app, and it supplies a short-lived access token instead of an API key. Its reach is Messages and token counting within a single workspace. The method is App Attest.